Voice mode conversations in Claude are saved like any other chat, so everything you talked through is there as text when you return, and Claude can draw on memory and your past conversations. That makes it possible to combine voice mode with dictation, which turns speech into text in the message box. For example, think something through aloud on a walk, ask Claude to sum up the plan, then open the chat again at your desk and dictate the follow-up.